Tomás, a construction estimator, leaves his laptop open in the truck so that a long Claude Cowork task can finish while he walks the site. His firm has a Claude Enterprise plan and his role is set to "Custom," so custom roles decide his features.

Three capabilities are worth telling apart. Cowork grants access to Claude Cowork. "Cowork in the cloud" lets members run Cowork tasks on Anthropic's infrastructure instead of their own computer, so tasks can keep running across desktop, web, and mobile, which is what Tomás needs. "Chat and Cowork unified" lets members use the new unified Claude experience, which combines chat and Cowork. An Owner toggles these in Organization settings > Roles. If the organization has a deprecation date for the separate chat and Cowork experience, all three stop being separate role capabilities after that date.